An unfamiliar name is the problem for a small audio transcription service. Someone else published a plugin, a bundle of connectors and tools, that includes the service's Claude connector, and people arriving that way may not know whose site they are joining.

Signing in with Claude, a beta service, lets the developer add an optional Continue with Claude page. When Claude's request reaches the authorization server with `idp_hint=claude`, the parameter that asks for sign-in through Claude, the server could redirect straight to Claude's approval page. A developer who wants people to see the site first shows a page with one button that uses any of the allowed phrases. The page should name the product, because people might come from a plugin that the developer didn't publish.